**Q: The Windsor.ai plugin for Claude has tools for destinations and account matters too, doesn't it?**

Yes, judging by the tool names in the Windsor.ai listing in the Claude marketplace, which gives names without descriptions. Four tools have "destination" in the name: `get_destinations`, `get_destination_setup_info`, `get_destination_tasks` and `create_destination_task`. Another four are named for the user, login, subscription and contact: `get_current_user`, `get_windsor_login_url`, `get_subscription_url` and `contact_windsor`. They appear in the same tool list as `get_data`, `list_actions` and `execute_action`, among others.